**Claude Enterprise surveys are anonymous, right? I was going to tell my team that.**

Don't tell them that, because responses aren't anonymous. The CSV export includes each respondent's email. Responses go to your organization's admins, and Anthropic accesses them only as needed to run the service. Regulated data such as PHI should not be put in responses.

Results update while the survey is live. You can see the response rate, a breakdown by surface and group, bar charts for multiple-choice questions, and a feed of written answers that you can filter by group. Each survey can be exported to CSV. Organizations using customer-managed encryption keys (CMEK) can't use surveys yet.